**The `anthropics/claude-ai-mcp` issue tracker**

`anthropics/claude-ai-mcp` is the GitHub repository whose issue tracker, at https://github.com/anthropics/claude-ai-mcp/issues, takes reports of Claude Model Context Protocol (MCP) connector failures. Use it when the connector diagnostic checklist hasn't found the cause. A report about a connection or sign-in failure should include:

- the `ofid_` reference ID shown in the claude.ai error message and page URL
- your server URL
- what your server-side logs show during the attempt